Test-time compute, the computation a model spends while producing an answer, can be scaled with image tokens in vision tasks for Claude Fable 5.1. The mechanism is to let the model pick a region of the picture and receive that region back, cut out and enlarged, so that it can inspect particular details more deeply. The tool that does this is an image-cropping tool, and it helps on complex visual inputs such as dense charts.